Marco is new to the cloud team at a bicycle manufacturer. He has the details of an Amazon S3 bucket in front of him and needs to describe it to Anthropic in Terraform, but he isn't sure which fields to fill in or whether to paste the full address.

The `anthropic_beta_external_storage` resource of the Anthropic Terraform provider (public beta) takes three values under `provider_config.aws`. `account_id` is the 12-digit ID of the AWS account that owns the bucket. `bucket_name` is the name without `s3://`: 3 to 63 lower-case letters, digits and hyphens, starting and ending with a letter or digit. `region` is the bucket's AWS region, and activating the storage fails if Anthropic can't use buckets there. Marco swaps his own details for these sample values:

```terraform
resource "anthropic_beta_external_storage" "example_beta_external_storage" {
  provider_config = {
    aws = {
      account_id  = "111122223333"
      bucket_name = "acme-safety-retention"
      region      = "us-east-1"
    }
  }
}
```